**Q: Writing MCP client code is the one ticket nobody on my team wants. Can a Claude API request reach an MCP server's tools without it?**

It can. The Claude API has a feature for this called the MCP connector. MCP, the Model Context Protocol, is an open protocol for linking AI models to data sources and tools. With the connector, the Messages API connects to MCP servers directly, so your team has no MCP client to build. Tool calling, which is the capability you're asking about, is among the features it supports. One thing to note in your planning: the MCP connector is available in beta.